**Q:** Length limits for title tags and meta descriptions in Anthropic's marketing plugin?

**A:** Under 60 characters for the title tag and under 160 characters for the meta description. Both limits come from the on-page SEO checklist in the `content-creation` skill, part of the marketing plugin in Anthropic's knowledge-work-plugins repository. The meta description also has to compel the click. The same checklist covers the URL slug, which gets no character count but should be short and descriptive. All three elements, the title tag, the meta description and the slug, should include the piece's primary keyword, meaning the one main keyword chosen for that piece of content.